**I assumed the Claude API drops the oldest messages as a chat gets long, like a rolling buffer. Does it?**

In standard Claude API requests, previous turns are preserved completely and tokens accumulate progressively in the context window, the text the model can reference while responding.

Each turn has two phases. The input is all previous conversation history plus the current user message. The output is a text response, which then becomes part of the next turn's input. By turn 3, the input contains the first user message, the first response, the second user message, the second response, and the third user message.

The rolling behavior you describe exists elsewhere: chat interfaces such as claude.ai can also manage the context window on a rolling "first in, first out" basis.